`prompt_id` and `prompt` identify a case on a `results.jsonl` row in the `/claude-api build-eval` layout, with `prompt` holding the full text. The ordered `tags` list labels the case: `tags[0]` is the primary grouping key and the eval table's section header, while later tags show as chips beside the prompt in the eval and transcript views. `meta` is carried through and never rendered.

```json
{"prompt_id": "q17", "prompt": "What's AAPL trading at?", "tags": ["quotes", "easy"], "meta": {"note": "from pilot set"}}
```